The `axt-verify` report summarizes a check of the Access Transparency transparency log, a beta Claude Platform feature. It prints your origin (the log's identifying string), the tree size and root hash of the signed checkpoint it verified, the tree size the append-only check started from, and a count of events by outcome. Passing `--json` produces the same report as one JSON object on each line. Every event has one of four outcomes: verified, pending, not logged or failed. Verified means a leaf rebuilt from the served event is committed at that event's index in the signed log.